Editing the version digits in a Claude Sonnet 5 link does not reproduce the listed link for Claude Sonnet 5.5, because the two paths have different shapes. Anthropic documents Sonnet 5 at https://www.anthropic.com/claude-sonnet-5-system-card, directly under the host, and Sonnet 5.5 at https://www.anthropic.com/document/claude-sonnet-5-5-system-card, under `/document/`. These are two separate system cards, titled Claude Sonnet 5 System Card and Claude Sonnet 5.5 System Card.